Stepping through the file edits Claude made in the last turn is possible in Claude Code with a `/replay` command, which the sample mod `replay-theater` adds. For a forecast of the context window drawn above the prompt, the sample to look at is `token-weather`. Anthropic shares these mods, plugins that change how Claude Code looks and behaves, without support in `claude-code-playground`. Like any mod, they run with the user's permissions.